**Questions and answers on managing Claude Tag from code**

*What is the Claude Tag API, and when did it appear?*
It is Anthropic's interface for handling Claude Tag's Slack settings programmatically. Anthropic announced it on October 23, 2026, as a beta for Claude Enterprise, with IT teams and admins as the intended audience.

*Can an approval process control where Claude is active in Slack?*
Yes. One of the three uses Anthropic describes is turning Claude on from an approval workflow, one channel at a time.

*What are the other two uses?*
Anthropic says an organization can keep its Claude Tag configuration in version control. It can also audit what applies in every Slack channel, and that audit can include where each setting comes from.

*Who creates the credential?*
The Primary Owner of the Claude Enterprise organization does. That person creates an Admin API key in claude.ai.

*Which scopes are involved?*
A scope is the permission given to the key, and two are named for this API. The Admin API key is created with either `read:claude_tag` or `write:claude_tag`.

*Where are the endpoints?*
They are found under `/v1/organizations/claude_tag/`.

*Does the beta involve a particular header?*
It does. The endpoints are in beta for Claude Enterprise and are used with the `experimental-claude-tag-2026-10-21` header.